# Worked example: a D4 finding passes through adjudication

Consider how the fraud-detection skill in Anthropic's anthropics/healthcare repository handles a single finding from detector D4, one of four types (D2, D4, D7, D13) that need judgment and do not auto-confirm.

The finding first appears in Detect, the opening stage of `workflows/investigate.js`. That file is a Claude Code dynamic Workflow that proceeds Detect → Adjudicate → Synthesize, started from the entry SKILL.md, which coordinates the run and does none of the arithmetic.

In Adjudicate, one agent takes the finding. The CMS Coverage (LCD/NCD) medical-necessity policy index, held in the local cache, is the enrichment that feeds D4 adjudication. It sits beside two other enrichment sources: ICD-10-CM from NLM Clinical Tables for code validity and description, and the NPI Registry for provider taxonomy and status. All three were fetched by `scripts/fetch-enrichment.js` into `$CLAUDE_HEALTHCARE_DATA/fraud-detection/data-cache/enrichment/` and are loaded by `scripts/enrichment.js`, which spares the deterministic pipeline any runtime auth or drift and keeps it fully reproducible. The healthcare plugin's bundled MCP servers for CMS Coverage, ICD-10 and NPI Registry are available for interactive exploration at this stage, though the pipeline does not depend on them.

Suppose the agent concludes that the allegation is weaker than it looked. It may downgrade or dismiss the finding and record an auditable reason in `adjudication.reason`. Suppose instead it suspects a larger problem. It still cannot raise the dollar figure or add a second finding.

Synthesize then writes the provider's narrative as separate, clearly marked model output, using no number that the deterministic stage did not compute. Finally, `scripts/apply-stages.js` merges the workflow's return into `referrals.adjudicated.json` and `referrals.final.json`.